**`age` and `pg_dump` version requirements**

`age` and `pg_dump` are tools to have on the machine that upgrades self-hosted Claude Managed Agents. `age`, an encryption tool, is used by the backup commands and must be version 1.4.0 or later. `pg_dump` is required for Kubernetes deployments. Its major version has to equal that of the database server (16 or later), or a restore can fail, and it must be able to connect to the database.